**Moving three engineers from one workspace to another via the Admin API. What auth do I need for each step?**

Use an access token with the `org:admin` scope throughout. In a Claude Console organization, requests that change who has access count as sensitive actions, and by default API keys can't perform them. Your move touches these endpoints on `https://api.anthropic.com`:

```
POST   /v1/organizations/workspaces/{workspace_id}/members
POST   /v1/organizations/workspaces/{workspace_id}/members/{user_id}
DELETE /v1/organizations/workspaces/{workspace_id}/members/{user_id}
```

The first adds an engineer to the new workspace, the second changes their role there if you need to adjust it, and the third takes them out of the old one. Each of the three is sensitive. Sending an API key under default settings gets a 403 with `api_key_sensitive_actions_disabled`.